A part-time bookkeeper for a bicycle repair shop has cleaned up duplicate entries before, and she is wary of letting Claude record purchases in the shop's Orla books. Her question is specific: if a request to log a parts order gets sent again after a hiccup, will the order appear twice?

Orla's connector for Claude guards against this. Every write made through it takes an idempotency key, a value that identifies the write, so a retried call cannot become a second transaction. The rule covers all four kinds of write that the connector performs: recording a transaction, correcting a transaction's category, payee or note, setting a budget's limit, and recording a shared expense. For the parts order, a retry of the same call leaves one transaction in the books.